A team lead has been asked to review a freshly written guide to her company's warehouse and wants a checklist for deciding whether anything is missing. One exists at the end of `references/example-output.md`, a file in the `data-context-extractor` skill of the `data` plugin in Anthropic's repository anthropics/knowledge-work-plugins. The file presents a generated data-analyst skill for the fictional e-commerce company ShopCo on Snowflake and says that the example demonstrates eight elements:

1. Complete frontmatter with triggering description
2. Dialect-specific SQL notes
3. Clear entity disambiguation
4. Terminology glossary
5. Standard filters as copy-paste SQL
6. Metric definitions with formulas
7. Navigation to reference files
8. Real, runnable query examples

She can go through her guide item by item and compare each part with the matching part of the ShopCo example.